**Spotting a dropped connection in Zoom Client View**

A status of 3 means a Client View app on the Zoom Meeting SDK for Web has been disconnected, and at that point `data.errorCode` is available to log. The remaining values of `data.status` cover connecting (1), connected (2) and reconnecting (4). According to the Zoom plugin's error-code reference in Anthropic's knowledge-work-plugins repository, these updates reach a callback registered with `ZoomMtg.inMeetingServiceListener` for the `'onMeetingStatus'` event.

```javascript
ZoomMtg.inMeetingServiceListener('onMeetingStatus', (data) => {
  if (data.status === 3) {
    console.error('Disconnected:', data.errorCode);
  }
});
```